**Q: Release status of MCP tunnels? GA, or something earlier? I need it for a planning doc.**

Write down "research preview." MCP tunnels on Claude Platform, the feature that routes traffic to MCP servers inside your private network, are at that stage, and you have to ask for access before trying them. The request form is at https://claude.com/form/mcp-tunnels. Put the access request ahead of the hands-on work in your plan, such as creating a tunnel in the Claude Console or deploying the tunnel stack with Helm or Docker Compose. If your company uses Claude Enterprise, note that MCP tunnels in Claude Enterprise have separate guidance from the Claude Platform version.